Once a Claude model is no longer available for use, every request sent to it fails. Anthropic calls this state Retired. A developer whose code still names `claude-opus-4-1-20250805`, which reached that state on August 5, 2026, gets an error from the Messages API on the Claude API, and the fix is to switch to an active model, meaning one that is fully supported and recommended. The error that signals the problem is a 404 `not_found_error`.